Two limits on switching off Zoom AI Companion features reach an app as events in the Zoom Meeting SDK for Windows, according to the Zoom plugin in Anthropic's knowledge-work-plugins repository. If the host's client doesn't support stopping Notes, the signal is `onHostUnsupportedStopNotesRequest()`. If certain features cannot be turned off, they are listed in `features`, an `IList<AICompanionFeature>*` that the app can loop over. That list is the argument of `onAICompanionFeatureCanNotBeTurnedOff`, and both callbacks are overridden from `IMeetingAICompanionCtrlEvent`.

```cpp
for (int i = 0; i < features->GetCount(); i++) {
    AICompanionFeature feature = features->GetItem(i);
    // Handle each feature
}
```